A rating usually stays where it is when a quarter is inline or mixed. An upgrade comes under consideration when two things hold together: results well ahead of expectations and raised guidance. The mirror case, significantly worse results plus a guidance cut, puts a downgrade under consideration. Three further inputs inform the call: how the stock reacted, whether it looks expensive or cheap against the new estimates, and any shift in risk/reward asymmetry. These criteria are Step 11, Assess Rating Impact, of the earnings-analysis skill in the earnings-reviewer plugin from Anthropic's financial-services repository.